**The `model` object of a Bedrock agent**

`model` is an object, not a plain string, in the example agent returned by the beta Archive Agent endpoint for Claude Managed Agents on Amazon Bedrock. It has four keys: `id`, `effort`, `inference_geo` and `speed`.

```json
"model": {
  "id": "us.anthropic.claude-sonnet-5-5",
  "effort": {
    "type": "low"
  },
  "inference_geo": "inference_geo",
  "speed": "standard"
}
```

The `effort` key is itself an object with a `type`, shown here as `low`.